**`create_before_destroy` on `anthropic_beta_tunnel_certificate`**

`lifecycle { create_before_destroy = true }` is the setting to put on an `anthropic_beta_tunnel_certificate` resource in the Anthropic Terraform provider so that a tunnel's only CA certificate can be replaced without a gap. With it, Terraform registers the new certificate first and archives the old one afterwards. The order matters because a tunnel with no certificate refuses MCP traffic.

```terraform
resource "anthropic_beta_tunnel_certificate" "example_beta_tunnel_certificate" {
  tunnel_id          = anthropic_beta_tunnel.example_beta_tunnel.id
  ca_certificate_pem = var.tunnel_ca_pem

  # When the certificate changes, register the new one before archiving the old one.
  lifecycle {
    create_before_destroy = true
  }
}
```